**Handover letter to the Organization Admin who will submit our EFS platform application**

Dear Wen,

You are taking over our application to offer Enterprise Frontier Safeguards (EFS) on Amazon Bedrock, so here is what you should know before signing anything.

We qualify as a "platform" in the sense Anthropic uses: a company that serves Claude through Bedrock to its own customers, who are called "end customers". EFS keeps retained prompts and responses in storage that the customer controls. The setup reaches only the models that EFS covers.

You were chosen because the process needs an Anthropic organization with the `ant` CLI signed in as an Organization Admin. Your role does not replace permission to apply. That must come from two places, our Anthropic account team and our AWS account team.

Two limits hold for every applicant. Traffic that includes protected health information (PHI) must not use EFS, and a Business Associate Agreement (BAA) with a cloud provider makes no exception to that. Separately, a company that has a BAA with Anthropic can't currently get EFS for its organization on Amazon Bedrock.

Take the most care in the Verification Portal, the Anthropic site that the application link opens. Once our AWS account is linked to an Anthropic organization there, we can't unlink it ourselves. The correct organization is the one that will hold our user profiles, which identify end customers to Anthropic, so check which one you are signed in to. In the portal you then link the AWS account, apply to be a platform, and accept the EFS terms for customer use.

Regards,
Ilse